Several people at an architecture firm have asked for the same addition to Claude, and the operations manager, who administers the account, wants to talk to each of them before deciding. He needs to know what the firm already has, what has been asked for, and by whom.

The connector endpoints of the Claude Admin API answer all three questions. They let an admin list the organization's connectors and its connector requests, including who asked for each one. Listing is a read, so his call needs one of three accepted scopes: `read:connectors`, `read:org_audit`, or `read:compliance_org_data`.

Anthropic announced these endpoints on December 9, 2026. They are in beta on Enterprise plans, and HIPAA organizations aren't included, so he should confirm that the firm qualifies first.